A running coach's app exports workout history as comma-separated files and keeps training plans in Markdown. Believing that Claude's document input needs PDFs, the developer built a step that prints both to PDF first.

The step can be deleted. Plain text files, including .txt, .csv and .md, are usable directly in a `document` content block on the Messages API. The route runs through the Files API: upload with the MIME type `text/plain`, then give the file's `file_id` as the block's source. In Python:

```python
client = anthropic.Anthropic()
with open("workouts.csv", "rb") as f:
    file_upload = client.files.upload(file=("workouts.csv", f, "text/plain"))
```

The .csv file is uploaded as `text/plain` too. This needs a platform that supports `file_id` sources. Binary formats are another matter: .xlsx and .docx files must become text or PDF first.